Project tags are a Claude Enterprise plan feature for tracking spend by cost code. When an organization requires them, a user creating a project has to set a value for each required tag. Both the tag names and the values are visible to all users in the organization, so sensitive information should be kept out of them.